**Tool search plus `defer_loading`: where it starts to pay**

Tool search combined with `defer_loading` is the Claude API cost lever for applications carrying many tool schemas or heavy ones. A tool schema is the definition that describes a tool to the model, and it consumes input tokens. The lever introduces a search step, which has its own cost. Under roughly 10K tokens of schemas, that step is overhead and the lever should be skipped.